**A good line and a bad line in the same log**

After updating a Claude Enterprise MCP tunnel on Docker Compose, the developer at a vineyard's order desk reads the log of the tunnel client container:

```bash
docker compose logs tunnel-client
```

She sees `relay authenticated` and nearly moves on, then spots a line containing `at capacity` further down.

The check hasn't passed. It has two conditions: the log shows `relay authenticated`, and it has no `at capacity` line. When either fails, the cause is found in the tunnel client errors guidance.

Once both conditions hold, one step remains. After a change on any platform, whether Docker Compose, Helm, Argo CD or `kubectl apply`, the tunnel is tested with a tool call. The exception is a change deployed as part of another procedure's steps, which skips that test here.